Publishing a flow in Zoom Contact Center needs the same granular OAuth scope as editing it, `contact_center:update:flow:admin`. Entry points follow the scopes of the flow itself: adding them takes `contact_center:write:flow:admin`, which also covers importing a flow, and removing them takes `contact_center:delete:flow:admin`, which also covers deleting a flow. The Flows table in `skills/oauth/references/granular-scopes.md`, part of the Zoom plugin in anthropics/knowledge-work-plugins, lists all six endpoints under the `flow` resource.